A backend developer hears that her company, on Claude Enterprise, has just set company-wide rules for Claude. She assumes her own saved preferences are now pointless and considers deleting them. She should keep them. The new rules are organization instructions, which Owners and Primary Owners on Team and Enterprise plans set for everyone in chat, Claude Cowork, and Claude Code. They take precedence when an individual instruction directly contradicts them, but individual user instructions still apply to anything the organization instructions don't address. Suppose the organization text says only "Respond in formal English." Her personal request for a short worked example with each explanation covers different ground, so Claude keeps following it in her conversations alongside the formal tone. A personal line asking for casual language is the kind that would give way.